**Q: My recollection is that the `/research-synthesis` template scores impact and effort with simple high, medium and low ratings. Is that correct, and are there other tables?**

That's correct. The output template of this skill in Anthropic's Design plugin has two tables. The first, "Insights → Opportunities", pairs what was learned with what could be done and rates both Impact and Effort as High/Med/Low:

```markdown
| Insight | Opportunity | Impact | Effort |
|---|---|---|---|
| [What we learned] | [What we could do] | High/Med/Low | High/Med/Low |
```

The second sits under "User Segments Identified" and describes each group of users:

```markdown
| Segment | Characteristics | Needs | Size |
|---|---|---|---|
| [Name] | [Description] | [Key needs] | [Rough %] |
```

Size in that table is a rough percentage.